# Code review: which ID goes first in workspace sub-resource calls

**Context.** A pull request adds admin helpers that use the beta `client.beta.organization.workspaces` resource of the Anthropic TypeScript SDK. `client` is an SDK client, and `params` stands for each call's request parameters object.

**Submitted code (the last three calls are wrong):**

```ts
const ws = client.beta.organization.workspaces;
await ws.members.add(workspaceID, { ...params });
await ws.members.update(workspaceID, { ...params });          // wrong
await ws.serviceAccounts.remove(workspaceID, { ...params });  // wrong
await ws.rateLimits.update(workspaceID, { ...params });       // wrong
```

**Comment 1.** The `members.add` line is correct. It posts to /v1/organizations/workspaces/{workspace_id}/members, takes the workspace ID first and returns `BetaWorkspaceMember`. `members.list`, the GET on that path that returns `BetaWorkspaceMembersPage`, also starts with the workspace ID.

**Comment 2.** Calls on one member address /v1/organizations/workspaces/{workspace_id}/members/{user_id}, and their first argument is the user ID. That applies to `retrieve` (GET), `update` (POST) and `remove` (DELETE). The first two return `BetaWorkspaceMember`, while `remove` returns `MemberRemoveResponse`.

**Comment 3.** One service account's membership lives at /v1/organizations/workspaces/{workspace_id}/service_accounts/{service_account_id}. Its `retrieve` (GET), `update` (POST) and `remove` (DELETE) begin with the service account ID. Expect `BetaServiceAccountWorkspaceMember` from the first two and `ServiceAccountRemoveResponse` from `remove`.

**Comment 4.** `rateLimits.update` wants the rate limit ID first. It posts to /v1/organizations/workspaces/{workspace_id}/rate_limits/{rate_limit_id} and returns `BetaWorkspaceRateLimit`. Its sibling `rateLimits.list` does take the workspace ID: it sends GET /v1/organizations/workspaces/{workspace_id}/rate_limits and returns `BetaWorkspaceRateLimitsPageCursor`.

**Corrected code:**

```ts
const ws = client.beta.organization.workspaces;
await ws.members.add(workspaceID, { ...params });
await ws.members.update(userID, { ...params });
await ws.serviceAccounts.remove(serviceAccountID, { ...params });
await ws.rateLimits.update(rateLimitID, { ...params });
```